When a remote MCP server is protected by one API key or bearer token, Claude can include that value in a header of each request it makes. Whoever adds the custom connector types the credential in a single time; in a Team or Enterprise organization, that is an Owner acting for all members. The option is open to custom connectors on the Free, Pro, Max, Ultra, Team, and Enterprise plans, and its type name is `static_headers`.